A live sports-commentary chat shows words on screen as they arrive, so its wrapper sets `stream: true` on every call. The developer adds a call before kickoff to load the long team-and-rules prompt ahead of the crowd, reuses the wrapper, and gets an `invalid_request_error`.

The pre-kickoff call is a Claude API cache pre-warm, a request with `max_tokens: 0` that writes the shared prompt into the prompt cache. It cannot be streamed, because `stream: true` together with `max_tokens: 0` is rejected. A plain call works, and it returns immediately after processing the prompt with `content: []`, `stop_reason: "max_tokens"` and a populated `usage` block. In Python:

```python
client.messages.create(
    model="claude-opus-5-6",
    max_tokens=0,
    system=[{
        "type": "text",
        "text": SYSTEM_PROMPT,
        "cache_control": {"type": "ephemeral"},
    }],
    messages=[{"role": "user", "content": "warmup"}],
)
```

If the live calls set adaptive `thinking` or `effort`, add the same values here.